**Manual reviews this month, an automated job later. Same login for both?** We read Safety Case messages on Claude Platform.

Both need an access token with the `flagged_messages:read` scope, but the Safety Cases API (beta) has a different route for each place the read runs.

On your own computer, as an admin of the Claude Console organization, use CLI sign-in:

```bash
ant auth login --profile flagged-messages --scope flagged_messages:read
```

That command makes `flagged-messages` the active profile for every client on the computer, and its token does nothing except read flagged messages, so other requests that use it fail.

For the automated job, use Workload Identity Federation. Create a federation rule with the same scope in the Claude Console, match it to one exact workload identity, and make sure the rule's service account has the admin role.